Before adding anything to Claude, a freelance event planner likes to know exactly what it can do. He is weighing a note-taking integration and asks a simple question: which actions does it offer, and do they cover drawings, charts and written text?

The Goodnotes listing in the Claude marketplace answers with three named tools:

- `draw_svg_image`
- `generate_mermaid_diagram`
- `create_markdown_text_document`

The listing also describes three kinds of output, and the names line up with them. It says Goodnotes creates vector graphics and illustrations from SVG code, generates structured diagrams from Mermaid syntax, and renders markdown content as formatted rich text documents. For the planner, that means a venue icon, a timeline of the day and a written brief each match one of the three listed tools.